**Test plan: five fixtures for a Compliance API settings client**

A client that parses `GET /v1/compliance/organizations/{org_uuid}/settings`, the Claude Compliance API endpoint that reports one linked organization's enforced settings, needs fixtures that cover more than the happy path.

**Fixture 1: the envelope.** Assert that the object has `"type": "effective_organization_settings"`, an `organization_id`, a `settings` list and an `api_keys` list.

**Fixture 2: every row type.** A row consists of `name`, `type` and `value`. The parser should branch on `type`, which is `boolean`, `integer`, `string_list`, `provisioning_mode` or `data_retention`, because that field decides how `value` is shaped. Include one nested row and one flat row:

```json
[
  {
    "name": "data_retention_periods",
    "type": "data_retention",
    "value": {"chat": {"type": "fixed", "timescale": "day", "duration": 90}}
  },
  {"name": "content_redaction_enabled", "type": "boolean", "value": true}
]
```

The first row should decode as a fixed chat retention window of 90 days.

**Fixture 3: a short list.** Delete one row and confirm that the client neither crashes nor reports "off". The rows vary by organization. The endpoint leaves out any setting that the organization's administrators cannot change, whether Anthropic policy controls it or the organization does not have it available. The expected label is "not controllable by this organization's administrators".

**Fixture 4: identifier format.** Use a bare UUID such as `91012d09-e48b-438e-a489-1bebfd8fa6f9` for the top-level `organization_id`. It equals `uuid` from List organizations. A validator that demands the `org_` prefix, which Activity Feed, chat and project records carry, must not run on this field.

**Fixture 5: one 404.** A single canned 404 Not Found is enough, since four causes return the same response: an unknown organization, a malformed UUID, an organization outside the parent's tree, and a parent without access to the endpoint. Assert that the client draws no conclusion about whether the organization exists.